**Listing configured agents in Claude Code**

A Claude Code user who wanted to see every agent that had been configured got a CLI command for it on February 20, 2026. The command came with Claude Code 2.1.50 and printed a list covering all configured agents. To get that list in version 2.1.50, the user ran `claude agents`.